Learning about Claude by actually working with it is possible without leaving the lesson, because the AI assistant from Anthropic sits on the page to help with the ideas being taught. A learner has to be signed in for this to work. Once that condition is met, the feature is there from lesson one of Claude 101, the course on Claude Academy.